**My workload is too heavy for Claude Code's hosted cloud VM. What are my options?**

*Our monorepo build needs far more than the roughly 4 vCPUs, 16 GB of RAM, and 30 GB of disk that an Anthropic-hosted cloud environment offers. Do I have to give up on driving Claude Code from the web?*

No, there are two routes for workloads beyond those limits. The first is Remote Control, which runs Claude Code on your own hardware. It connects the web and mobile interfaces to a session on your machine, using that machine's network and files instead of a cloud environment. The second is a self-hosted environment, in which cloud sessions run on compute that your organization operates.